SOC2, HIPAA, PCI-DSS and ISO 27001 are the four frameworks against which the Opsera DevSecOps plugin can audit code. Its entry in the Claude plugin marketplace calls this evidence-based compliance auditing: the codebase is mapped to the frameworks, and remediation roadmaps come out of the process. The command that runs the audit is:

```
/compliance-audit
```